On a freshly set up laptop, a platform engineer named Kofi tries to bring a cloud task down to his terminal. The branch fetch fails, yet he never saw the passphrase prompt or the new-host question he expected from SSH.

The fetch that `claude --teleport` performs in Claude Code never waits for terminal input. If git or ssh would ask for a password, a key passphrase, or confirmation of a new SSH host, the fetch fails. The checkout then succeeds only when the local clone already has the cloud session's branch.

For the passphrase and new-host cases, Kofi prepares the machine first. He loads his key into `ssh-agent`, runs one fetch by hand so the host gets recorded, and then teleports:

```bash
git fetch
claude --teleport
```